Jonas, a data analyst at a publishing house, is designing a table to hold details about his organization's groups and needs to know which columns to create before any data arrives.

His rows will come from the Claude API's Get Compliance Group endpoint, `GET /v1/compliance/groups/{group_id}`. A successful 200 response is a JSON object with seven fields: `id`, `created_at`, `description`, `name`, `roles`, `source_type` and `updated_at`.

```json
{
  "id": "rbac_group_012rppKaSVsmTo6NqRDXQXNF",
  "created_at": "2025-03-12T18:22:41.123456Z",
  "description": "All members of the engineering organization",
  "name": "Engineering Team",
  "roles": [
    "rbac_role_01SGBg3kEnZrdsVR2QmyJbvD",
    "rbac_role_01HtCd4mFoAseWS3RnzKcwE7"
  ],
  "source_type": "scim",
  "updated_at": "2025-03-14T09:05:17.456789Z"
}
```

Jonas creates one column per field. Three of them must accept null: `created_at`, `updated_at` and `roles`. The `roles` column also has to hold a list of strings rather than a single value.